**Q: How does a Zoom Meeting SDK bot tell "I'm in" apart from "the person I'm joining for isn't here yet"?**

The Linux bot example in the partner-built Zoom plugin (`anthropics/knowledge-work-plugins`) reads both from the SDK callback `onMeetingStatusChanged`. A status of `MEETING_STATUS_INMEETING` counts as a successful join. On `MEETING_STATUS_FAILED`, it compares `iResult` with `MEETING_FAIL_OBF_OWNER_NOT_IN_MEETING`. A match means the owner, the user whose OBF ("on behalf of") token the bot presented, is absent, and a flag records that.

```cpp
void onMeetingStatusChanged(MeetingStatus status, int iResult) {
    std::lock_guard<std::mutex> lock(callbackMutex);
    if (status == MEETING_STATUS_INMEETING) {
        joinSuccessful = true;
        callbackCV.notify_one();
    } else if (status == MEETING_STATUS_FAILED) {
        if (iResult == MEETING_FAIL_OBF_OWNER_NOT_IN_MEETING) {
            ownerNotPresentError = true;
        }
        joinSuccessful = false;
        callbackCV.notify_one();
    }
}
```